**The `single-arm (no Δ)` notice for `context.history_file` cases**

`single-arm (no Δ)` is a notice that Claude Code's `claude plugin eval` prints on stderr, naming cases that resume a saved transcript through `context.history_file` and ran only with the plugin loaded. This is the default when the target is a path such as `.` rather than an installed plugin's name, on the assumption that the recorded conversation already reflects the plugin. To compare the resumed turn with and without the plugin, request both arms:

```bash
claude plugin eval . --ablation with-without
```